A project at a housing agency has wound down, and Lena, the tenant administrator, wants to reclaim access from that team. Its organization has 30 people on one tier. She types 20 under the organization's name, saves, and the portal refuses.

This is a rule of the **Seats** page in the Claude for government tenant admin portal. A save is rejected if it reduces a seat tier below the number of people already seated on that tier in that organization. With 30 people seated, 20 is too low. The order of steps matters. Lena first asks the organization's owners to unassign people from the tier, ten of them in this case. Once only 20 remain seated, she enters 20 and clicks the organization's **Save**, and the reduction takes effect immediately.